**Q: Quick inventory please. Every Anthropic-provided tool on the Claude API, sorted by who executes it.**

There are twelve, six of each kind.

Server tools run on Anthropic's infrastructure:
- web search
- web fetch
- code execution
- advisor
- tool search
- MCP connector

Client tools have a schema that Anthropic defines, and your application executes them:
- memory
- bash
- text editor
- computer use
- browser use
- wait

Two pairs are easy to confuse. Code execution is a server tool while bash is a client tool, and web fetch is a server tool while browser use is a client tool. Supported models vary by tool and by tool version.